**Example Co's bucket in `us-east-1`, registered from Python**

Account `444455556666` will hold a bucket named `exampleco-claude-retention` in `us-east-1`, and your organization must register it for Enterprise Frontier Safeguards (EFS). Those three values and `"type": "aws"` form the `provider_config`. Example Co's profile ID has to go in now, with no chance to attach it afterward. In the Claude Platform Python SDK, the method for this is `client.beta.organization.external_storage.create()`.

```python
client = anthropic.Anthropic()

aws_config = {
    "type": "aws",
    "account_id": "444455556666",
    "bucket_name": "exampleco-claude-retention",
    "region": "us-east-1",
}

storage = client.beta.organization.external_storage.create(
    display_name="Example Co retention",
    user_profile_id="uprof_011CZkZCu8hGbp5mYRQgUmz9",
    provider_config=aws_config,
)

print(storage.id, storage.status.type)
```